**Q: Where does the conversation list in the assistant-ui quickstart's sidebar come from, and why wouldn't it show every session in my workspace?**

It comes from the Claude Managed Agents API. The sidebar in Anthropic's assistant-ui quickstart is a `RemoteThreadListAdapter`, defined in `lib/managed-agents/session-list-adapter.ts`, built over `client.beta.sessions.list()`. The results are filtered by a `metadata` tag, so only sessions that this quickstart created appear. A thread and its session share one identifier: the thread id and the session id are the same string. The archive and delete actions in the sidebar's dropdown map onto `sessions.archive()` and `sessions.delete()`.